**Q: When doc-coauthoring tests a document with sub-agents, is answering the sample reader questions the entire test?**

It isn't. After the question round, Anthropic's doc-coauthoring skill from the anthropics/skills repository has Claude announce additional checks and invoke a sub-agent to examine the document for ambiguity, false assumptions and contradictions. Claude summarizes whatever turns up. If issues are found, it reports that Reader Claude (the fresh instance with no context from the authoring conversation) struggled, lists the specific issues, says it intends to fix those gaps, and loops back to refinement for the problematic sections. This version of Reader Testing applies where sub-agents are accessible, for example in Claude Code.